Token limits rarely decide the choice between current recommended Claude models, because 17 of the 18 have the same ones: 1M tokens of context and 128K tokens of max output. An application that sends a 500K-token input can therefore target any current Fable, Opus or Sonnet model, any current Mythos model if the organization is verified, or Claude Haiku 5.5. The model that falls short is Claude Haiku 4.5, whose context window is 200K tokens and whose output stops at 64K tokens.